An algebra teacher spots a wrong number in problem two after her four Word documents are finished, and she asks Claude to patch the worksheet file quickly.

On the Word path, the `k12-lesson-differentiation` skill (anthropics/k12-teacher-skills) tells Claude never to edit a generated document directly and never to write layout code. Every change goes into `differentiation.json`, the single file from which the teacher plan and three tier worksheets are made, and the documents are then re-rendered, which the skill describes as instant. Her correction is made in that file.

The skill also tells Claude not to open, cat, head or grep the renderer scripts, meaning everything in `scripts/`. Its reason is that their behavior is fully specified by `rendering/docx.md`, so reading the script source reveals nothing that the instructions don't already state.